**Does old fast mode code break on Claude Opus 5.5?**

Code that was written during the research preview and still attaches the beta header keeps working with Claude Opus 5.5, even though that model stopped requiring the header on October 15, 2026. The opposite move needs care. Fast mode for Claude Opus 4.8 and Claude Opus 5 was still in research preview at that date, so fast mode requests to them had to go on carrying it. The header in question is `fast-mode-2026-02-01`.